**Q: `anthropic.Anthropic()`, but async. What's the class called?**

`anthropic.AsyncAnthropic`. It is the asynchronous client of the Anthropic Python SDK for the Claude API, and it ships in the same `anthropic` package as the synchronous one. Here are the two side by side:

```python
import anthropic

client = anthropic.Anthropic()
async_client = anthropic.AsyncAnthropic()
```

Use `anthropic.Anthropic()` in synchronous code and `anthropic.AsyncAnthropic()` in async code. The async client runs on the default httpx2 HTTP backend. If the workload is highly concurrent, there is an alternative: install `anthropic[aiohttp]` and pass `DefaultAioHttpClient()` as the `http_client` argument of `AsyncAnthropic`.